**Decision Guide: An RBAC Group Request Was Refused**

RBAC Groups are groups of Users in a Claude Enterprise tenant, managed through the Claude platform's organization API. Two error codes, both sent with HTTP status 400, concern owner access. Work through these questions when a change to a group does not go through.

**Is the `error_code` `rbac_group_grants_owner_access`?**
If so, one of the roles attached to an RBAC Group in the request grants owner access. The API declines three kinds of change for that group: adding members (whether directly or by way of an invite), removing members, and deleting the group. The details object is `RBACGroupGrantsOwnerAccessErrorDetails`. Carry out the change in the organization's admin settings in Claude.

**Is the `error_code` `rbac_group_owner_access_unconfirmed`?**
In this case the API was unable to complete its check of whether an RBAC Group in the request grants owner access, and so it changed nothing. The details object is `RBACGroupOwnerAccessUnconfirmedErrorDetails`. Do not resend the request, because retrying it will not help. The remedy is again the organization's admin settings in Claude.

**Was the request a deletion of a provisioned group?**
`DELETE /v1/organizations/rbac_groups/{rbac_group_id}` deletes an RBAC Group, but it has a separate limit unrelated to owner access. A group with source type `"scim"`, meaning that an identity provider provisioned it, cannot be deleted via the API for as long as a directory is connected.

The two error codes differ in what the API learned. The first reports that a role does grant owner access, while the second reports that the question was left unresolved.